A Claude Cowork task can be started from a phone or from any browser. The same two routes serve for checking on a task. A task here means a piece of multi-step work that the person describes and that Claude plans and executes, working directly with the person's files, folders, and apps.